**What keeps the Rust MCP chatbot from calling tools forever on a single question?**

A constant named `MAX_TOOL_TURNS`. The Rust Model Context Protocol (MCP) client tutorial (docs version 2026-07-28) declares it with the other constants in `src/main.rs`:

```rust
const MAX_TOOL_TURNS: usize = 10;
```

Its job is to bound how many rounds of tool calls one query may take, and the tutorial fixes that bound at 10. The limit is per query, so each question you type gets up to 10 rounds. It is separate from the client's other limits: `MAX_TOKENS` (10000) caps thinking and reply together, while `REQUEST_TIMEOUT` (120 seconds) applies to each request sent to Anthropic's Messages API.